**`IChatClient` adapters in v13 of the Anthropic C# SDK**

`IChatClient` adapters are what `AsIChatClient()` produces in the Anthropic C# SDK. In version 13, the first release to use Claude API version `2026-10-21`, these adapters ignore three sampling options on `ChatOptions`: `Temperature`, `TopK`, and `TopP`. Whatever value an application assigns to any of them has no effect on calls made through the adapter.